An insurance-free hobby, stamp collecting, has its own valuation chatbot, and one collector's stored conversation just came back condensed. The developer needs the request that carries on from there.

The chatbot uses message threads with threshold compaction (beta) on the Claude API. Threads are append-only, so it sends a create request for a new thread, with `system`, `tools`, the same edit, and the headers `message-threads-2026-08-12` and `compact-2026-01-12`. The first message is an `assistant` message containing the `compaction` block alone, provided its `content` isn't `null`. The response's other blocks and all earlier messages are omitted. This bot has no tools:

```json
{
  "model": "claude-opus-5-6",
  "max_tokens": 16000,
  "system": "You help collectors assess stamps.",
  "thread": { "type": "create" },
  "context_management": {
    "edits": [{ "type": "compact_20260112", "pause_after_compaction": true }]
  },
  "messages": [
    {
      "role": "assistant",
      "content": [{ "type": "compaction", "content": "Summary of the conversation: ..." }]
    }
  ]
}
```